An accounting firm is launching an agent that drafts monthly financial reports. The house formatting rules already exist in writing, and the developer doesn't want the first few reports to come out wrong while the agent picks up the rules through corrections.

Claude Managed Agents lets her pre-load a memory store, the beta feature that keeps text documents across sessions, before any agent runs. Seeding is optional. Each entry gets a `path` and its `content`. With the Python SDK, she creates the store and then adds the rules:

```python
store = client.beta.memory_stores.create(
    name="Report Standards",
    description="House formatting rules for monthly reports.",
)
client.beta.memory_stores.memories.create(
    store.id,
    path="/formatting_standards.md",
    content="All reports use GAAP formatting. Dates are ISO-8601...",
)
```

When the store is attached to the very first session, the reference material is already there for the agent to read.